**I assumed my server would pass Claude's words along while they're being written. Why does my chat window stay blank until the entire answer lands?**

That assumption only holds when streaming is enabled. In a standard, non-streaming setup with the Claude API, your server sends the user's message to Claude and then waits for the complete response before it sends anything back to the client. Because a response can take 10-30 seconds to generate, the user sits through an awkward delay with no feedback that anything is happening. If someone types "What is quantum computing?", your server has nothing to forward until the whole answer is finished. Enabling response streaming gives the server small pieces of text to pass along as Claude produces them.